**The Vercel plugin for Claude Tag**

The Vercel plugin from Anthropic's plugin marketplace is the companion to the Claude Tag Vercel connector. Its job is to let Claude know how to call the Vercel API, so the connector should be paired with it. An admin adds the plugin on the **Skills and plugins** tab of the Claude Tag admin settings, at `https://claude.ai/admin-settings/claude-tag?access=plugins`.